A teaching assistant gets a message from a student who tried to add a Claude Code extra and saw `/plugin isn't available in this environment`. The student asks what to do next, and the assistant's first question is where the student is working.

That question matters because the fix is to install the plugin from the surface in use. In the Claude Code VS Code extension, the student follows the extension's own steps for installing a plugin. In a terminal that the student has access to, there are two routes. One is to run `claude` and type `/plugin` in the session. The other skips the session and installs straight from the shell:

```shell
claude plugin install <plugin>@<marketplace>
```

Here `<marketplace>` is the catalog that Claude Code installs the plugin from.